Messaging that speaks to an account's most pressing priorities is what Claude's insights allow sales reps to send, according to Anthropic's case study of Tome, which ranks this above engaging accounts faster. The reasoning is that a business's overall strategic initiatives are the signal of whether it needs a given product. That view was stated by Tome executive Sarin Devraj.